The value-creation-plan skill, part of the private-equity plugin in Anthropic's anthropics/financial-services repository, lists six trigger phrases in its description: "value creation plan", "100-day plan", "post-close plan", "EBITDA bridge", "operating plan" and "value creation levers". A trigger phrase is wording in a request that the skill is written to respond to. The skill itself structures post-acquisition plans that map revenue, cost and operational levers to EBITDA.